A veterinary clinic's appointment-reminder service needs a small Claude model, and the developer copies a model name from a tutorial written months ago. It names Claude Haiku 4.5, the test calls succeed, and she wonders whether success means it is the right pick for a fresh build.

The calls work because Claude Haiku 4.5, which came out on October 15, 2025, remains available. Its lifecycle status, though, is Active (legacy). The Haiku model that is current today is Claude Haiku 5.5, and Anthropic's guidance is that developers on Claude Haiku 4.5 should consider migrating to it. For this service, she can look at the Claude Haiku 5.5 overview for its specs and at the Claude Haiku 5.5 migration guide, which describes what changes when code moves over from Claude Haiku 4.5.